**A stray space, a leading hyphen, a login in the hostname**

Small defects are enough to invalidate a domain for the web tools of Claude Managed Agents (beta header `managed-agents-2026-04-01`). Whitespace is refused. So are embedded credentials, and so is a label with a hyphen at either end, as in `-docs.example.com`. What passes is a registrable domain name or one of its subdomains, built from ASCII letters, digits, dots, underscores and hyphens. A name with non-ASCII characters has to be converted to Punycode, the `xn--` form, before it goes into `allowed_domains` or `blocked_domains`.